**How long a disabled user keeps a Claude apps gateway session**

Disabling someone in the corporate identity provider ends their Claude Code gateway session through expiry. The condition is that the identity provider rejects the user's next refresh attempt. Once it does, a session signed in to the Claude apps gateway with `/login` runs out within the period set by `ttl_hours`.